**Do I need to create a token and set `MCP_INSPECTOR_DAEMON_TOKEN` before mcpdo will work?**

No, you can leave it unset. `MCP_INSPECTOR_DAEMON_TOKEN` is the IPC (inter-process communication) token that the experimental `mcpdo` client presents to its background daemon, `mcpdod`, or uses to start it. When the variable is absent, the `mcpdo` command that starts the daemon generates a token, and the daemon publishes it to `mcpdod.token`. Running `eval "$(mcpdo private)"` sets the variable for you, together with `MCP_INSPECTOR_DAEMON_DIR`, so that the current shell gets its own daemon. The token governs who can command the daemon, not what a connected server can do.